Knowledge Catalog is a plugin in the Claude plugin marketplace on claude.com. According to its listing, the plugin connects to Knowledge Catalog so that users can work with data and AI artifacts across their data platform. The listing names four activities: discovering those artifacts, managing them, monitoring them, and governing them. Its description reads: "Connect to Knowledge Catalog to discover, manage, monitor, and govern data and AI artifacts across your data platform".